**Self-test: reading Compliance API data correctly**

The Compliance API returns Claude Enterprise session transcripts in two families: local (on users' machines or in Claude add-ins) and remote (in the cloud). It also offers the Activity Feed, a log of organization events.

**1. A `tool_result` in a remote Cowork transcript has three long `text` entries. Do they share a single 10,000-byte allowance?**

No. The default truncation of 10,000 bytes applies to each `text` entry in a `tool_result`, and separately to each `tool_use` input. On request, the limit goes up to about 1 MiB each. Local transcripts follow identical rules.

**2. A dashboard groups all sessions by `status`. Which rows break it?**

The local ones, which carry no `status`. Their metadata, from the list and retrieve endpoints, consists of owner (`user.id` and email address), organization, workspace, `product_surface`, `created_at` and `updated_at`. Remote metadata comes from the list endpoint and covers owner, organization, status, timestamps, `product_surface` and `scheduled_task_id`.

**3. Can the number of `user` messages in a remote transcript serve as a count of human prompts?**

It cannot, because not every `user` message there is from a person. The transcript is also not a full list of Claude's inputs: some messages that Claude received are left out.

**4. An organization never configured content retention. How long do its chats last, and does the Activity Feed's retention period decide that?**

Chat, file and project content is kept indefinitely by default, unless a user deletes it sooner. Rules that the organization configures replace the default. The Activity Feed's retention has no bearing on this, since it is independent of the content retention policy.